A magazine's web editor keeps the site's templates in a private GitHub repository and wants her deployed agent to work on them. The agent needs a credential to clone the code, and she asks whether that credential will show up in Terraform's records.

In the `anthropic_beta_deployment` resource of the Anthropic Terraform provider, the GitHub authorization token used to clone the repository goes in `resources.github_repository.authorization_token_wo`. It is required for private repositories and optional for public ones. The string is sensitive and write-only: write-only arguments are never stored in Terraform state or shown in plan output, and setting one needs Terraform 1.11 or later.

Terraform cannot see when the token changes, so she also sets its version companion and changes that number with every new token:

```terraform
github_repository = {
  url                            = "<GitHub URL of the repository>"
  authorization_token_wo         = "<token>"
  authorization_token_wo_version = 1
}
```